`compliance_configuration_restricted` is a `403` code in the Claude Tag API (beta, Claude Enterprise only), with this message:

```text
this organization's compliance configuration does not let Claude Tag store anything new
```

It has two causes. Under a restricted compliance configuration, such as zero data retention, the API refuses every `POST` request, including one that only clears a value. With a customer-managed encryption key, the API can refuse some requests. For either cause, ask the Anthropic account team what the organization can change.